A thorough undergraduate intern fears that a handful of structures is too little context for his first binder-design session. He is ready to spend the afternoon collecting every related structure he can find.

The README of the Binder Gauntlet sample, in Anthropic's life-sciences repository, says that "Four or five entries are plenty for a first run." Its script already places four PD-L1 entries from the Protein Data Bank (PDB) in `target/`: 4ZQK, 5IUS, 5C3T and the optional 5X8L. Other public PD-L1 entries exist, including more antibody complexes, small-molecule-induced dimers and the two-domain ectodomain. If the intern wants Claude to see more of them, he searches the PDB by the UniProt accession of human PD-L1, Q9NZQ7.